When a session in Claude Code's agent view is marked failed and the message names your corporate launcher, one cause is a script that starts Claude Code as a child process and then exits. The child becomes an orphan the background service has no way to track, so the service reaps whatever the script left. A launcher configured through `CLAUDE_CODE_PROCESS_WRAPPER` has to replace itself with Claude Code instead of forking, which means its last step must be `exec "$@"`. The variable requires v2.1.208 or later, and Windows ignores it because it doesn't support `exec`.